**We edited one sentence near the top of our system prompt and left the block with `cache_control` untouched. Why did Claude's prompt cache stop matching at that block?**

The cache entry isn't keyed on the marked block alone. In the Claude API, the entry is a cumulative hash of the prefix: it covers every block from the start of the prompt up to and including the breakpoint, which is the block carrying `cache_control`.

Altering any block at that position or ahead of it gives the next request a different hash. Your edited sentence sits before the breakpoint, so the new hash no longer equals the stored one. An edited tool definition has the same effect, since `tools` precede `system` in the prefix.